Will migrating this app to a current Claude model save money, or mostly improve answers? The reply depends on how hard the workload is, and one eval run can indicate it. Run the highest new-generation tier that is plausible on cost, at low effort, against a quality floor fixed beforehand. A pass matched the ordinary regime in the measured migrations, and a fail matched the frontier-hard regime. This probe is the entry cell of the model × effort walk.